The `ant apply` command is how the Anthropic CLI (`ant`) supports version-controlled resource files on Claude Platform. The CLI, through this command, is the recommended way to keep six kinds of resource as files under version control:

- agents
- environments
- skills
- memory stores
- vaults
- deployments

The command is run from a terminal:

```bash
ant apply
```